A freelance web developer bills by the project and wants quicker responses from Claude Code, but he first needs to know what the extra speed costs. Claude Code 2.1.154 made fast mode on Opus 4.8 available at a fraction of its previous cost: 2x the standard rate for 2.5x the speed.

His shell profile still sets `CLAUDE_CODE_OPUS_4_6_FAST_MODE_OVERRIDE`. Version 2.1.154 deprecated that environment variable and set its removal for 06/01. Users who wanted fast mode on Opus 4.6 were told to switch models and then turn fast mode on:

```
/model claude-opus-4-6[1m]
/fast on
```

Version 2.1.160 then removed the variable, which became a no-op.